**Multiple and static file references in Claude Code slash commands**

File references written with `@` bring a file's contents into a Claude Code slash command, and the plugin-dev command-development skill shows two forms that need no argument placeholder. A multiple reference names several files in the same prompt:

```markdown
Compare @src/old-version.js with @src/new-version.js
```

A static reference points at known files, so the user passes no arguments at all:

```markdown
Review @package.json and @tsconfig.json for consistency
```

The first example goes on to ask for breaking changes, new features and bug fixes.